Claude keeps naming a project lead who moved to another team months ago, and Yuki, an ordinary member of the Slack channel, corrects it by hand in every thread.

Claude Tag, Claude working in Slack channels, records memories as it works, and those can be fixed directly. Anyone in a channel can ask Claude Tag what it remembers and tell it to update or forget an entry, so Yuki can write: "What do you remember about our project lead? Update it to Sam."

An Owner of the Claude organization has a second route. From the ⋯ menu on a workspace's or channel's page, `View memory files` opens the memory files for reading, editing or deleting. Memory files and transcripts are separate records, so deleting a memory file doesn't delete transcripts.